### I never chose an API version. Do my Go requests have one?

**Question:** First project with Claude here. Nothing in my Go code mentions an "API version," so I assume I'm not using one. If I am, how would I get a newer one?

**Answer:** You are using one. Each request to the Claude API runs under an API version, and the Anthropic Go SDK supplies it for you: it's the version that was current when your major release of the SDK came out.

To adopt a newer API version, upgrade the SDK to a new major version. Moving to `2026-10-21`, for example, means upgrading to v2, since 2.0.0 is the first release to use it:

```bash
go get github.com/anthropics/anthropic-sdk-go/v2
```

Your imports then need the `/v2` module path as well.